A property management company expects a maintenance digest from its agent every Friday, but this week none arrived. The developer searches the list of sessions, finds nothing for that date, and starts sketching a homemade heartbeat log.

Claude Managed Agents (beta) already keeps that history for scheduled deployments, which start agent sessions on a cron schedule. A deployment can fail to trigger, for example when its `environment` resource has been archived or when session creation is rate-limited. In those cases there is no session to inspect. Each attempt, however, generates a deployment run record, which tracks successes and failures independent of the session lifecycle.

The Python SDK lists those records:

```python
for run in client.beta.deployment_runs.list(
    deployment_id=deployment.id,
):
    print(run.created_at, run.session_id or run.error.type)
```

A rejected Friday attempt shows up with an error type, such as `environment_archived_error`, in place of a session ID.